An irrigation cycle in a greenhouse-control assistant lasts several minutes, and sometimes a valve jams midway. The developer already answers the tool call immediately and reports the outcome later. For the jam, she plans to mark the late reply as an error with `is_error` while keeping the status field that her other replies use.

The Claude Messages API doesn't allow that combination. With async tools, a slow call first gets a `tool_result` block with `status: "running"`, then a second block for the same call. One block can have `status` or `is_error`, but not both. A failure can be reported through `status` alone, as in this Python example:

```python
result = {
    "type": "tool_result",
    "tool_use_id": tool_use_id,
    "content": "Zone 4: the valve jammed during the cycle.",
    "status": "failed",
}
```

SDK helpers deserve a check too. Where a helper sets `is_error` automatically, skip it and build the `tool_result` block by hand.